**Questions and answers: documents, tickets and sub-agents in the Agent SDK workshop**

These answers cover the Python breakout exercises in Anthropic's `anthropics/agent-sdk-workshop` repository, where each agent is configured in a `config.py` file.

**Which tools let a breakout agent cite internal documents?**
`search_knowledge_base` and `read_document`. Both belong to the `knowledge` tool category, whose data lives in `knowledge_base.json` and `documents.json`. Any agent that cites internal docs is a candidate for it.

**Where do `get_ticket` and `add_ticket_note` come from?**
They are part of the `support` category, together with `lookup_customer` and `list_open_tickets`. The category reads `customers.json` and `tickets.json` and is aimed at customer support and account management.

**Which sub-agent sorts or routes items such as incoming tickets?**
`classifier` categorizes and routes items. It is enabled by adding its name to the `SUBAGENTS` list.

**What separates `researcher` from `verifier`?**
The first gathers information on a focused question, and the second fact-checks specific claims. Both depend on the `knowledge` category, which for `researcher` is the minimum requirement.

**What do the remaining sub-agents do?**
`summarizer` reduces long content to key points, `writer` turns rough notes into clean prose, and `procedure_runner` goes through checklists one step at a time using the `ops` category. That makes six pre-built sub-agents in total.

**Which model do the sub-agents use?**
All six run on haiku.

**What would an account management agent that routes tickets and checks claims look like?**

```python
TOOL_CATEGORIES = ["support", "knowledge"]
SUBAGENTS = ["classifier", "verifier"]
```